A subtitling studio's sync tool shows the same message, "bad repository name," for every failure after GitHub housekeeping. Staff want it to say what actually happened.

The Claude Tag API (beta, Claude Enterprise organizations only) distinguishes cases when an update to a Bundle's repository lists contains a former GitHub name:

| What changed | Error |
| --- | --- |
| A repository was renamed | `400` with `repository_renamed` |
| A repository moved to another connected GitHub organization | Can be the same error |
| A GitHub organization was renamed | `repository_not_available` for its former `owner/*` entry |

For `repository_renamed`, the tool can display `error.details.current_names`, which maps each former name to its current one, then correct the saved list and send it again to Update Bundle Repositories. The message shouldn't insist on a rename, because a transfer can produce that error too. A former name can also be accepted in some cases when something else has taken it.